The identity team at an engineering consultancy has updated its authorization server to list tunnel addresses. The developer who owns the documentation-search MCP server wonders whether his side needs anything, since his server still names the internal login host.

It does. Split metadata, the Claude Enterprise method for OAuth through an MCP tunnel that edits both metadata documents, also covers the MCP server's `/.well-known/oauth-protected-resource`, which Claude reads to find sign-in URLs. Its `authorization_servers` entry must point at the same tunnel hostname as the authorization server's new `issuer`:

```json
{
  "resource": "https://docs.abc123.tunnel.anthropic.com/mcp",
  "authorization_servers": ["https://auth.abc123.tunnel.anthropic.com"]
}
```

He copies the new `issuer` exactly. If it has a path, such as `/realms/example`, that path goes into `authorization_servers` as well. If the authorization server puts `issuer` in its tokens, his MCP server must also accept both the old and new values.